Before an application executes an operation against the Zoom API, three checks can come first: whether the token is valid, whether it has the required scopes, and whether the user has permission on the resource. Executing the operation is the fourth and last step. This ordered sequence of token validity, scopes, resource permissions and execution is the authorization validation flow set out in the Authorization Patterns reference, a file in the partner-built Zoom plugin for Claude.